A trial associate who ran a timeline yesterday runs it again today and is asked the same opening question about screening. Nothing is broken. Step 0 of the `/chronology` skill in Anthropic's claude-for-legal repository is a privilege gate that runs first, every time. Claude is told to ask, "Before I extract: how have the sources been privilege-screened?" and to extract nothing until the user picks a posture.

There are three choices. A means all sources are cleared. B means they are mixed or not yet screened. C means abort and screen first: the skill pauses, the user screens the sources, and then returns and re-runs it. The gate exists because source documents are often privileged. The associate has to answer A, B or C on each run.